Searching and prospecting for B2B contacts and companies in Claude is covered by eleven of the 24 tools in the Lusha plugin. Two are `contacts_search` and `companies_search`. For contact prospecting there are `prospecting_contact_search`, `prospecting_contact_enrich` and `prospecting_contact_filters`, matched on the company side by `prospecting_company_search`, `prospecting_company_enrich` and `prospecting_company_filters`. The group is completed by `decision_makers_search` and the lookalike pair, `lookalike_companies` and `lookalike_contacts`.